# Decision guide: which control fits the need in an enterprise Claude Code rollout?

A platform team rolling out Claude Code has several controls with different jobs. Matching the need to the control avoids configuring the wrong one.

| Need | Control |
|---|---|
| Isolate the filesystem and network at the OS level | Sandboxing |
| Get skills and hooks to the whole organization | Plugins and private marketplaces |
| Control the agent's tool surface centrally | Managed MCP |
| Monitor Claude Code | OpenTelemetry monitoring and the analytics dashboard |
| Read an Enterprise activity feed, retrieve chats or delete chats | Compliance API |

**Isolation or tool control?** Choose sandboxing when the question is about filesystem and network boundaries enforced by the operating system. Choose managed MCP when the question is which tools the agent has. MCP is an open standard, and the managed form places that tool surface under the organization's central control.

**Authoring or distributing?** Skills and hooks are controls in their own right. Once a team wants them available organization-wide, the distribution mechanism is plugins together with private marketplaces.

**Monitoring or the Compliance API?** Claude Code monitoring is based on OpenTelemetry, and an analytics dashboard is available alongside it. The Compliance API serves a different set of tasks: it supplies the Enterprise activity feed, and it supports both retrieval and deletion of chats. A request to fetch or remove a chat therefore points to the Compliance API.